To pick out the current sign-in among several in Claude for Government, look for the entry labeled **this session**. The other active sign-ins can be compared by when they started, how they were established and which kind of application they belong to. All of this appears one sign-in per row on the web portal's **Sessions** tab.